**Q: A colleague insists `eager_input_streaming` only exists on Anthropic's own API, so our Vertex AI build can't use it. Is that true?**

Your colleague is mistaken. Setting `eager_input_streaming: true` on a tool stops the API from buffering each tool-input parameter, so fragments stream as Claude generates them. The field is available for all models on Vertex AI, and also on the Claude API, Claude Platform on AWS, Claude Models on Google Cloud (Anthropic managed), Amazon Bedrock and Microsoft Foundry.

The known trouble spot is older Amazon Bedrock deployments. Those running Opus 4.5, Opus 4.6, Sonnet 4.0, Sonnet 4.5 or Haiku 4.5 have returned a 400 on the field. If one of yours does, remove the field for that deployment.